**Keeping a managed MCP server off in Claude Code**

Suppose an organization supplies Model Context Protocol (MCP) servers to all of its Claude Code users with the `managedMcpServers` managed setting, and one of those servers should stay off. Leaving it out of `allowedMcpServers` is not the way to do that, since that setting's reach is limited to servers users have added on their own. The setting to use for switching off an organization-provided server is `deniedMcpServers`.